**Q: Apart from channels, messages and shared spaces, what else does the Zoom Team Chat API cover? I'm curious whether things like emoji or reminders have their own endpoints.**

Both do, with 3 operations each. The Team Chat inventory in the partner-built Zoom plugin for Claude (anthropics/knowledge-work-plugins) groups endpoints by tag, and twelve of its tags are smaller ones:

- IM Groups: 8 operations
- Chat Channel Mention Group: 7
- Chat Migration: 7
- Legal Hold: 6
- Chat Files: 4
- Chat Emoji: 3
- Chat Reminder: 3
- Contacts: 3
- Chat Sessions: 2
- Reports: 2
- IM Chat: 1
- Invitations: 1

IM Groups is the biggest of these, while IM Chat and Invitations have a single operation apiece.